**Q: So with the On-Call Kit, Claude watches our metrics and decides whether an alert reaches the on-call engineer?**

No. The paging policy in the ONCALL.md template of Anthropic's On-Call Kit says deterministic alerts always page humans directly, and "Claude is never in the detection path."

The paging criteria your team writes have two other purposes. First, they are the values Claude uses when proposing deterministic rules, such as starter rules for new services and tuning proposals after incidents. Second, they define page-severity for Claude's own findings during triage, for example a correlation discovery or a symptom that no alert caught. Every page or no-page decision is logged, as rule 3a of the kit's `CLAUDE.md` requires.